**Vault environment-variable credentials in Claude Managed Agents: how they work and where they stop**

An agent that calls a non-MCP API or runs a CLI often needs a secret. In a Managed Agents cloud environment, the first-class mechanism is a vault credential of type `environment_variable`. The agent's shell holds an opaque placeholder rather than the secret, and the real value is substituted at egress, as the request leaves the environment.

Four cases fall outside this mechanism.

First, it depends on where the session runs. Self-hosted sandboxes do not yet support environment-variable credentials.

Second, some client programs inspect a credential's format locally before using it. Such a program sees the placeholder, not the real value, and may reject it.

Third, a vault credential means handing the secret to a vault, which is ruled out for a secret that must never leave your infrastructure.

Fourth, some calls need binaries that exist on your host, and a substituted secret does not supply them.

All four have the same alternative: a custom tool executed host-side. The agent declares the tool and emits `agent.custom_tool_use` when it wants the call made. For an allowed request, your orchestrator, the process reading the session's SSE stream, performs the call with its own credentials and replies with `user.custom_tool_result`.

The order of evaluation is therefore short. Ask whether the session is in a cloud environment and whether the vault credential fits the client, the secret and the call. If it does, use the vault. If the sandbox is self-hosted or any of the other three cases applies, move the authenticated call to the host.